# Troubleshooting: Claude Code errors on Google Cloud's Agent Platform

Match the symptom that Claude Code shows on Google Cloud's Agent Platform (formerly Vertex AI) to one of the entries below.

## "Could not load the default credentials"

Either set up Application Default Credentials:

```bash
gcloud auth application-default login
```

or point `GOOGLE_APPLICATION_CREDENTIALS` at the path of a service account key file.

## "model not found" (404)

Open Model Garden in the Google Cloud console and confirm that the model is Enabled. Next, verify that it is available in the location you specified. Certain models are offered only on `global` or on multi-region locations such as `eu` and `us`, and not in specific regions.

## "model not found" (404) with `CLOUD_ML_REGION=global`

Not every model supports global endpoints. Model Garden shows this under "Supported features". When a model lacks that support, two remedies exist:

- Name a supported model in `ANTHROPIC_MODEL` or `ANTHROPIC_DEFAULT_HAIKU_MODEL`.
- Give that model a region or multi-region location through its `VERTEX_REGION_CLAUDE_*` variable.

## 429 errors

Claude Code uses a primary model and a small/fast model, the latter for background tasks such as generating session titles. On a regional endpoint, make sure the selected region supports both of them. Moving to the global endpoint is worth considering for better availability:

```bash
export CLOUD_ML_REGION=global
```

After that change, the "Supported features" check from the previous entry applies to your models.

## Quota issues

Use the Google Cloud Console to view current quotas or to request an increase.